**Public names in the Anthropic Python SDK**

A public name in the Anthropic Python SDK is anything importable without an underscore, whether or not it is documented. For that reason, the anthropic-sdk-python CLAUDE.md has new modules, attributes and parameters start private and become public only on purpose. Every public name has to be supported from then on, so a helper, constant or parameter used only by the SDK stays private, even if exposing it would be convenient.